**My understanding is that if a child's first genetic test finds nothing, the data can sit for years before anyone looks again. Is that accurate?**

Yes, Professor Daniel MacArthur of the Centre for Population Genomics (a joint initiative of the Garvan Institute and the Murdoch Children's Research Institute) described exactly that to Anthropic and called it a compounding problem. When a first test gives no answer, a family may wait many years before it is analyzed again, even though new disease genes are published every week. The answer might have been available for a couple of years with nobody having the time or capacity to look. MacArthur said his team was building AI tools to return answers to families "not in years or even weeks, but ideally in hours."